**Design note: usage panels built from Claude Messages API spans**

This note sets out how a dashboard should treat four kinds of data on the OpenTelemetry span `anthropic.messages.create`, which the Anthropic SDK and the Claude API emit for Messages requests.

*Thinking tokens are a subset.* `gen_ai.usage.reasoning.output_tokens` counts thinking tokens, and those are already inside `gen_ai.usage.output_tokens`. The panel shows them as a share of output and never adds them on top. A missing value means that thinking tokens weren't counted separately, as on a model whose responses have no details for the output tokens, so the panel must not plot it as zero.

*Compaction tokens are separate.* `anthropic.usage.compaction.input_tokens`, which includes cache reads and writes, lies outside `gen_ai.usage.input_tokens`. Likewise, `anthropic.usage.compaction.output_tokens` lies outside `gen_ai.usage.output_tokens`. Both get their own series. A request without a compaction has neither attribute.

*Settings serve as grouping keys.* Three attributes describe how the request configured thinking and effort:

- `gen_ai.request.reasoning.level`: the `effort` in `output_config`
- `anthropic.thinking.type`: the request's `thinking.type`
- `anthropic.thinking.budget_tokens`: `budget_tokens` in the `thinking` object

Each appears only if the request set the value, so every grouping needs a "not set" bucket.

*Server tool use comes from other spans.* The response's server tool usage counts, `web_search_requests` among them, are not on a request's spans. The Claude API emits one tool span per use of a server tool, as a child of the API's request span, and the panel counts those.